# Design note: what is central and what is local in Claude Desktop for Claude for Government

An agency moving from Claude for Government Web, the retired web app, needs to know which parts of the new setup are controlled centrally and which sit with each user.

**Local: working data.** With Claude Desktop connected to Claude for Government, each user's device holds that person's conversations, projects, and files. Because of this, a project isn't shared between people, and a plan that depends on several staff opening one project has to change.

**Central: skills.** Administrators can hand the same skills to many users by adding them as a plugin in the admin portal. The audience is either everyone in the tenant or everyone in one organization. An agency that wants one office to have particular skills would pick the organization scope, and skills meant for all staff would go to the tenant.

**Central: the order of features.** The agency doesn't have to launch Chat and Cowork together. Chat can go out first, with Cowork enabled later, which helps when some devices aren't ready for Cowork.

**Central change, local action: enabling the import.** The Claude for Government Web import copies a user's own conversations and projects from the web app, and in an added organization Anthropic may have to enable it. Once Anthropic does, people who are already in that organization get a request from Claude Desktop to restart within the agency's restart deadline.